# How to Trace Lineage in an Unfamiliar Data Environment

Lineage is the path that data follows from raw tables to the tables that people analyze. The `/explore-data` skill, part of the Data Analyst plugin in Anthropic's knowledge-work-plugins repository, directs Claude to work out lineage backward from the point of consumption. Its procedure has five steps.

1. **Begin at the "output" tables.** These are the tables that reports or dashboards consume.
2. **Move upstream.** For each output table, ask which tables feed into it.
3. **Identify the layers.** Work out which tables belong to the raw, staging and mart layers.
4. **Map the transformation chain.** Follow it from the raw data to the analytical tables.
5. **Record the changes.** Note each place where data is enriched, filtered or aggregated.

Two of the skill's PostgreSQL schema queries show which tables are present when a warehouse is connected. The first gives an inventory of the `public` schema, with the name and type of each table:

```sql
SELECT table_name, table_type
FROM information_schema.tables
WHERE table_schema = 'public'
ORDER BY table_name;
```

The second ranks tables by size with the largest first. It reads `pg_catalog.pg_statio_user_tables`, computes each size with `pg_total_relation_size(relid)`, and formats the result with `pg_size_pretty`:

```sql
SELECT relname, pg_size_pretty(pg_total_relation_size(relid))
FROM pg_catalog.pg_statio_user_tables
ORDER BY pg_total_relation_size(relid) DESC;
```

These two queries report names, types and sizes. The dependencies between tables come from the five-step trace, which starts at what reports and dashboards use.